Memory is switched on in the first version of a scaffolded commerce agent unless the user declines it, and the answer is written to `enable_memory`. The user's answer alone does not change `memory_retention_days` or `memory_blocked_patterns`; those stay at their defaults until specific values are given. They are fields of `BaseAgentConfig` in `commerce-common/commerce_common/config.py` of anthropics/commerce-agents. This behavior comes from question 12 of the `/scaffold-commerce-agent` command in the commerce-builder Claude Code plugin.